"Token invalid / join fails" is the first entry in the Android troubleshooting guide for the Zoom Video SDK, found in the partner-built Zoom plugin of Anthropic's knowledge-work-plugins repository. It applies when the token is invalid or the app cannot join a session. The entry gives two checks. One is to verify that the backend issued the token with the correct Video SDK key and secret. The other is to confirm three details: the session name, the role claims and the expiration window.